# Troubleshooting: Claude can't call one tool from an MCP server in Claude Code

**Symptom.** An MCP (Model Context Protocol) server works in Claude Code, but one of its tools is unavailable to Claude.

**Ask Claude first.** When Claude Code excludes a tool for an invalid input schema, it tells Claude which tools were excluded and why, and writes the reason to the server's log.

**Cause 1: the schema breaks an API rule.** Two rules are checked as tools load. Top-level property names must be 1 to 64 characters of ASCII letters, digits, `_`, `.`, and `-`, and the schema must be valid against the JSON Schema draft 2020-12 meta-schema (a schema declaring another dialect skips this second check). Only the failing tool is dropped. Fix the schema on the server, and the tool returns the next time Claude Code loads that server's tools.

An exception applies when feature flag fetching is on and the flags haven't arrived. The tool then reaches Claude unchanged, and the server's log records `input schema would be rejected by the Anthropic API`. Before v2.1.328, such tools also weren't excluded with fetching off.

**Cause 2: a root-level `anyOf`, `oneOf`, or `allOf`.** Claude Code normally merges the branches, but it skips the tool if it can't produce a schema the Claude API accepts, or if feature flag fetching is on with flags not yet arrived. Read the reason in the `claude --debug=mcp` log.

**Cause 3: the name is too long.** If `/mcp` lists the tool, select it there and count the characters in its full name, such as `mcp__<server>__<tool>`. Above 128, Claude Code leaves it out, because the Claude API would reject the request; the omission keeps the server's other tools working.